**How does my code know which memory operation Claude is asking for, and can I reword the replies?**

Look at the `command` field inside the `input` of the `tool_use` block and branch on it:

```json
{"command": "view", "path": "/memories"}
```

Here the value is `view`; others include `create`, `str_replace` and `insert`. A handler for Claude's memory tool must cover every memory command, so don't stop at the ones you saw while testing.

Rewording is allowed. The specified behaviors and return strings, such as `File created successfully at: {path}`, are recommendations. Claude reads whatever text arrives in the `tool_result` block, so your application can return its own strings when it has a reason to. Rejecting paths outside `/memories` remains mandatory.